A localization agency translates entire video-game scripts, and its pipeline stitches together many partial replies because one reply runs out of room. Nobody waits on the results in real time. The developer would like a single, much longer response per script.

The Message Batches API allows up to 300k output tokens on certain models when the request carries the beta header `output-300k-2026-03-24`. The supported models are Claude Opus 5.5, Claude Opus 5, Claude Sonnet 5.5, Claude Sonnet 5, Claude Haiku 5.5, Claude Opus 4.8, Claude Opus 4.7, Claude Opus 4.6 and Claude Sonnet 4.6.

Two conditions apply. The higher limit is a beta for batches, not for synchronous Messages API calls. And Claude Haiku 4.5, with its 64K max output, is absent from the list, so an agency that wants a Haiku model here would choose Claude Haiku 5.5.